**Q: Is there an official container for the MCP Inspector, or do I have to build one? I'm on an ARM machine.**

You don't need to build anything. The MCP Inspector, the tool for connecting to and testing Model Context Protocol servers, is published on GitHub Container Registry as `ghcr.io/modelcontextprotocol/inspector`. The image covers both `linux/amd64` and `linux/arm64`. Start it with:

```bash
docker run --rm -p 127.0.0.1:6274:6274 ghcr.io/modelcontextprotocol/inspector
```

The `127.0.0.1:` prefix on the port mapping has to stay. It publishes port 6274 on loopback only, so just your own machine can reach it. Without the prefix, Docker publishes the port on every host interface, which exposes a backend that spawns processes to your local network.